**Debate Practice Simulator: three phases**

The Debate Practice Simulator is the React artifact that Claude creates in the Claude Academy debate practice example. It is an interactive tool for defending a position against a challenging opponent, and it is organized in three phases: a Research Phase, a Practice Interface and an Analysis Phase. These cover the opposition research, the practice rounds and the review of performance.